**Context separation in the orchestrator pattern**

Context separation is what makes the orchestrator pattern cheaper in Claude Managed Agents (beta). The frontier-model orchestrator sends its workers small delegation messages and gets distilled reports in return. Each cheap worker does its searching and fetching in a session thread of its own, so the megabytes of search results and web pages behind a report never pass through the orchestrator's context. The token-heavy reading is therefore billed at the worker model's rate.